**Q: Are Claude's custom widgets read-only? I assume an inbox widget can't actually touch my email.**

That depends on the access you allowed. Look at the sheet where you tap "Allow" in the Claude app. If it says "Can read and make changes," then tapping a button in the widget can change things in the connected app, and archiving an email is one example.

Claude can also check a widget's actions for safety. Those checks aren't free of limits: they count toward your usage limits. This applies to custom widgets in Claude for iOS, which are in beta on the Pro, Max, and Ultra plans.